# Decision guide: should a Managed Agents client act or wait?

A client of the Claude API's Managed Agents beta reads events from `GET /v1/sessions/{session_id}/events`. Two kinds of event often raise the question of whose move comes next.

## An idle event with `requires_action`

**Act.** The agent is waiting on blocking user-input events, such as a tool confirmation or a custom tool result, and `stop_reason.event_ids` lists the events it is blocked on.

- If you resolve all of them, the session returns to running.
- If you resolve fewer, `session.status_idle` is emitted again with what remains.
- If an id has appeared before and you already executed its call, do not execute it again. The same id can occur in several idle events.
- If the session has `async_tools` enabled, do not assume that it stays idle until you finish. It can resume after a partial resolution, after an accepted `user.message`, or without any input from the client, and the following idle event can list other ids.

## A `span.outcome_evaluation_end` event

This event closes one cycle of grading the agent's deliverables against a rubric. Its `result` determines what follows.

| `result` | Meaning | Another evaluation? |
|---|---|---|
| `needs_revision` | Criteria not met | Yes, so wait |
| `satisfied` | Criteria met, session goes idle | No |
| `max_iterations_reached` | Evaluation budget exhausted, criteria still unmet | No, but one final acknowledgment turn comes before idle |
| `failed` | Grader determined that the rubric does not apply to the deliverables | No |
| `interrupted` | User sent an interrupt during evaluation | No |